A CLAUDE.md file in Claude Code should hold only facts that Claude needs in every session: build commands, conventions, project layout and "always do X" rules. An entry that is a multi-step procedure, or that matters for just one part of the codebase, should move to a skill or a path-scoped rule. Large projects can break their instructions into topic-specific files in `.claude/rules/`, scoped to particular file types or subdirectories.